Claude Tag can remember important details and save instructions as Claude follows along in a channel of a team workspace like Slack. A team member can say: "Remember for this channel: include links directly to the source information in the event spreadsheet when answering questions." Claude saves that instruction, so the team does not have to explain the same thing repeatedly. Claude Tag is available for Team and Enterprise accounts.